Daniel has inherited a service that reviews pull requests. Somewhere in the old code, a call raises the cap on the model's thinking for large changes, and the higher cap then stays in place for every later review in the session. He wants to know how to undo it and whether new code should copy the pattern.

The call is `setMaxThinkingTokens()`, a method of the `Query` object that `query()` returns in the TypeScript Agent SDK. It changes the maximum thinking tokens, and it is deprecated: new code should use the `thinking` option instead.

While the old calls remain, passing `null` undoes the earlier calls and restores whichever `thinking` or `maxThinkingTokens` option the session started with.

```typescript
// q is the Query returned by query()
await q.setMaxThinkingTokens(null);
```

Daniel adds that line after each large review and plans the move to the `thinking` option.